The `view` error string in the Claude API memory tool applies when the requested file or directory does not exist. `view` shows directory listings or file contents, and your application produces the reply. The recommended text appears below. It has no "Error:" prefix, which sets it apart from the missing-path strings of `str_replace`, `insert`, `delete` and `rename`, all of which begin with that word.

```text
The path {path} does not exist. Please provide a valid path.
```